Coding conventions, project structure and framework-specific rules describe how an organization writes and arranges its code. A team that wants Claude to have these three things can deliver them through a product in the Claude marketplace whose listing groups them under the label "Development standards." That product is Tseha, which carries the tagline "Your coding standards, live in Claude."